**How often do families with a genetic disorder come away without a diagnosis, and what does that cost them?**

More than half the time, according to Professor Daniel MacArthur of the Centre for Population Genomics (a joint initiative of the Garvan Institute and the Murdoch Children's Research Institute). At the time of his interview with Anthropic, he said over half of all affected families could not be given a clear answer about exactly which DNA change is responsible. He listed the consequences. Such families are less likely to get access to family counselling and less likely to understand what the future looks like for their child. They are also much less likely to get access to targeted therapies or clinical trials.